`[VERIFY: specific fact]` is an inline marker that appears in skill outputs and drafts from the litigation-legal plugin in Anthropic's claude-for-legal repository. It flags a factual assertion that is "not yet confirmed to source," in the words of the plugin's README. Counsel verifies the flagged fact before relying on it. The marker is an action item, so a draft or triage in which it remains unresolved is not final.